`GET /v1/organizations/spend_limits/effective` in the Claude Enterprise Spend Limits API requires the `read:spend_limits` scope. It returns a `data` array with one row per current member, plus a `next_page` cursor. A row shows the member's effective spend limit, the `source` it resolved from, and spend so far in the period:

```json
{
  "data": [
    {
      "scope": { "type": "user", "user_id": "user_01AbCdEfGh" },
      "actor": {
        "type": "user_actor",
        "user_id": "user_01AbCdEfGh",
        "name": "Jane Smith",
        "email_address": "jane@example.com",
        "deleted": false
      },
      "amount": "50000",
      "currency": "USD",
      "period": "monthly",
      "source": { "type": "seat_tier", "seat_tier": "enterprise_standard" },
      "spend_limit_id": "spl_01XyZaBcDeFgHiJkLmNoPq",
      "period_to_date_spend": "31402.5"
    }
  ],
  "next_page": "page_..."
}
```